# Practice problems: SPIRE settings for Workload Identity Federation

These problems concern workloads that authenticate to the Claude API with JWT-SVIDs, the signed identity tokens issued by SPIRE. The federation issuer is registered with Anthropic in `discovery` mode, where the SPIRE OIDC Discovery Provider publishes the signing keys.

**Problem 1.** A SPIRE Server's `server.conf` sets only `trust_domain = "prod.example.com"`. The discovery provider is public at `https://oidc-discovery.prod.example.com`. What does federation still need?

*Solution.* It needs `jwt_issuer`, pointing at the provider's public URL. The version below also states the default token lifetime.

```text
server {
    trust_domain         = "prod.example.com"
    jwt_issuer           = "https://oidc-discovery.prod.example.com"
    default_jwt_svid_ttl = "5m"
    # ...
}
```

**Problem 2.** The server default is `"5m"`, but one registration entry overrides the JWT-SVID lifetime to 2 hours. The federation issuer keeps its default maximum. What happens to that workload?

*Solution.* Anthropic's token-exchange endpoint rejects its tokens, since 2 hours exceeds the 1-hour default maximum. Entry overrides face the same ceiling as `default_jwt_svid_ttl`, and tokens from non-SPIRE SPIFFE issuers are checked the same way.

**Problem 3.** The discovery provider is placed on a node that cannot reach SPIRE Server but has a SPIRE Agent. Which block belongs in its configuration?

*Solution.* Use `workload_api`, with `socket_path` and `trust_domain`, so the bundle arrives through the Agent's Workload API. The `server_api` block depends on reaching the Server's privileged API socket. `workload_api` also suits a provider that should have no Server API access.

**Problem 4.** A process on a bare-metal host runs as UID 1000. Which selector registers it, and what would matching on its path require?

*Solution.* `unix:uid:1000` is the host-level selector. Using `unix:path` requires `discover_workload_path = true` in the agent's unix workload attestor configuration.